# Decision guide: headers, proxies and network access in Claude Code

Several similar-sounding mechanisms arrived or changed in Claude Code 2.1.238 (August 20, 2026) and 2.1.239 (August 21, 2026). Pick by what is being reached.

**A self-hosted runner sits behind a proxy that wants new credentials each time.** Use `--proxy-authorization-command` or `--proxy-authorization-file` on `claude self-hosted-runner`. Version 2.1.238 added both for egress (outbound) proxies that demand a freshly issued `Proxy-Authorization` header on every connection.

**A plugin marketplace needs a short-lived token.** Use `headersHelper` on the url marketplace or on a catalog entry, supported from 2.1.238. It runs a command that mints HTTP headers for catalog fetches and same-origin archive fetches. On a catalog entry it runs only during install or update of that plugin, once its command has been shown, and `claude plugin install` and `claude plugin update` ask `[y/N]` unless given `-y`.

**An MCP (Model Context Protocol) server uses a `headersHelper`.** Consider where you define it. In 2.1.238, helpers from a project `.mcp.json`, a plugin or an agent file lost access to inherited credential environment variables, so such a helper can't count on reading them. Helpers in user, managed and claude.ai scope were moved to run from the Claude config directory, which matters for any relative path in the command.

**A tool in Claude Code on the web needs an anthropic.com page.** Look at the environment's allowed domains. Version 2.1.239 sent Bash and other tool requests for non-API anthropic.com hosts, www and docs among them, through the session's network proxy, which put them under that list.